A financial analyst at a logistics company finds that one cutoff treats her $40M freight revenue line and her $300K office supplies line alike. She wants starting numbers that differ by the size of the account.

Anthropic's finance plugin includes the financial-statements skill, which gives example materiality thresholds, the levels above which a variance needs investigation, in three size bands. Line items over $10M use $500K and 5%. Items of $1M to $10M use $100K and 10%. Items under $1M use $50K and 15%. The dollar threshold falls as the line gets smaller, while the percentage threshold rises.

Her freight revenue would fall in the $500K and 5% band, and office supplies in the $50K and 15% band. The skill labels these figures as examples with the instruction "adjust for your organization", so they are a starting point for her company's own thresholds.